The `cold-start-interview` skill, which sets up the litigation-legal plugin in Anthropic's anthropics/claude-for-legal repository, saves its finished practice profile at this config path, creating parent directories if they are missing:

```
~/.claude/plugins/config/claude-for-legal/litigation-legal/CLAUDE.md
```

Its section scaffold comes from the template at `${CLAUDE_PLUGIN_ROOT}/CLAUDE.md`, and the footer of the written file carries a date. Before finalizing, the skill has Claude check the result with the user by asking: "Here's what I captured — anything wrong?"